**Q: `helm upgrade` of our `cma-sandboxes` release said it succeeded, but the Claude Managed Agents pods are still on the old images. We mirror the images and pushed the new ones over our existing tag. What went wrong?**

The reused tag is the cause. Images pushed under the tag the cluster already runs restart nothing, so the old ones keep running while `helm upgrade` still reports success.

A newer chart names the newer images by its own version. If you mirror the images or build your own, push the newer ones under the newer release's version first, and if your settings file sets `image.tag`, change it to that tag. Pinned digests behave similarly: replace both digests with the newer release's. On GKE, a leftover 0.1.0 dispatcher image stops instead, unless `gke.sandboxAPIVersion` is `v1alpha1`.